**How Claude chooses when to delegate in Claude Code**

Before Claude hands a task to a subagent in Claude Code, it has to judge whether that specialized assistant fits the task. Claude makes the decision from a piece of text attached to each subagent, so that text needs clear wording. The text occupies context too, which is the reason to keep it brief. In the subagent's YAML frontmatter, it is the `description` field.